The backup path in a live-captioning Q&A panel works, but it starts late: throttled quick requests wait and retry twice before the normal-speed request ever goes out.

That delay comes from the Anthropic SDK, which retries fast mode `429` errors up to two times by default. Setting `max_retries` to `0` (the Python name) on the first `speed="fast"` request makes a rate limit error fail immediately, so the standard-speed fallback can begin:

```python
client.with_options(max_retries=0).messages.create(
    model="claude-opus-5-5",
    max_tokens=1024,
    speed="fast",
    messages=[{"role": "user", "content": "Hello"}],
)
```

The setting reaches further than rate limits. It also disables SDK retries for other transient errors, namely overloaded and internal server errors. The panel's code therefore takes on a second job: after one of those errors it has to resend the request itself, with its own cap on attempts.